Coming from Python, a developer of a Ruby fundraising tracker for a youth orchestra expects to pass a flag at creation to see pledges totalled live. The Claude Ruby SDK's beta tool runner, which executes tools when Claude calls them, is created without any stream parameter. Streaming comes from calling `each_streaming`.

```ruby
client = Anthropic::Client.new
runner = client.beta.messages.tool_runner(
  model: Anthropic::Model::CLAUDE_OPUS_5_6,
  max_tokens: 1024,
  tools: [CalculateSum.new],
  messages: [{role: "user", content: "Add pledges of 15 and 27."}]
)

runner.each_streaming do |stream|
  stream.each do |event|
    case event
    when Anthropic::Streaming::TextEvent
      print event.text
    when Anthropic::Streaming::InputJsonEvent
      print event.partial_json
    end
  end
  puts
end
```

`CalculateSum` is the tracker's own tool class. The outer block receives a stream for each turn and the inner block receives its events. A `TextEvent` exposes `text`, and an `InputJsonEvent` exposes `partial_json`.